A solo inventor of a garden irrigation valve runs a patent search in Claude and finds nothing that seems to block his product. He wonders whether he can treat that as clearance to begin selling and skip the lawyer.

He was using IP Author, a patent search and analysis plugin, and its listing in the Claude marketplace answers him directly: "Results are research support, not legal opinions, and should be reviewed by qualified counsel." The plugin searches IP Author's global corpus of 183 million patent publications and runs guided workflows, including freedom-to-operate research, which looks at whether a product may conflict with existing patents. What it returns is still research material. Following the listing's warning, the inventor should take the results to qualified counsel for review. IP Author can prepare downloadable research artifacts, so he has something concrete to hand over.